An administrator of a third-party (3P) Claude Desktop deployment who wants idle SSH and WSL sessions removed from computers has a setting for it. Removal happens 7 days past the `codeSessionRetentionDays` period; where work waits or may still run, the figure is usually 37 days. Two risks come with it: deleted sessions can't be restored, and Claude Code running on an SSH host can be ended. Version 18.19841.1, released on 2026-12-01, introduced the setting as `codeSessionRetentionIncludeSshAndWsl`, and it is off unless someone turns it on.